Three teams at a game studio share one lore bible, and each reaches Claude through AWS differently. The quest writers use Amazon Bedrock, the tools group uses Amazon Bedrock (bedrock-runtime), and the localization team uses Claude Platform on AWS. Their lore-checking bots all beg the model to "quote the paragraph you used" and then search for the quote with string matching.

Citations replace that workaround. The feature returns the exact passages behind each claim, and it works through the Messages API with all models on all three AWS offerings. Each team adds the lore as a document block in the user message:

```json
{
  "type": "document",
  "source": {
    "type": "text",
    "media_type": "text/plain",
    "data": "The river city fell in the third age. Its queen fled north."
  },
  "title": "Lore Bible",
  "citations": {"enabled": true}
}
```

The API extracts `cited_text` directly, and that text does not count toward output tokens, so dropping prompted quotes might lower costs.